Phase 5, "Financial Data Collection", of the S&P Global plugin's `earnings-preview-single` skill (anthropics/financial-services repository) has Claude gather the company's last 8 quarters of financials. The function used is `get_financial_line_item_from_identifiers`, called with these parameters:

```
period_type="quarterly"
num_periods=8
```

The skill lists six line items to retrieve this way: `revenue`, `gross_profit`, `operating_income`, `ebitda`, `net_income` and `diluted_eps`.